Finding out whether an invention has already gone public takes pointed questions. Was a paper submitted, and if so, what is the journal's policy and was a preprint posted (submission alone is not publication)? Did anyone speak at a conference, meetup or company event open to non-employees, or post to a public repo, blog, forum or social media? Was there a release, even a limited beta, or a quote, RFP response or offer for sale? Did investors or board members hear about it without an NDA? Claude covers these topics under `/ip-legal:invention-intake` in Anthropic's claude-for-legal repository.